**Retrying when another dream holds the memory store**

How to retry a blocked create request in the Claude API's beta Dreams API depends on the status of the dream, or asynchronous memory-reorganizing job, that is still writing to the same store. A short pause before retrying is the right step when that job is already `completed`, `failed`, or `canceled`. In any other status, let it end or cancel it before sending the request again. Its ID appears in the error's `message` if the server can identify it. This guidance covers the 409 `conflict_error` named `BetaTargetStoreHeldErrorObject`.